"How many users have logged in today?" A product manager named Ravi asks this most mornings, and each answer begins with working out again which database tables exist and how they connect.

The skill-creator guide in the plugin-dev plugin (anthropics/claude-plugins-official) uses that very query as its example of planning a reference. A skill is a package that gives Claude specialized knowledge, and its `references/` folder holds documentation that is loaded into context as needed. For a `big-query` skill, the guide's analysis observes that querying BigQuery requires re-discovering the table schemas and relationships each time. It concludes that a `references/schema.md` file documenting the table schemas would be helpful to store in the skill.

Ravi's data team can write that file once. The guide says information should live in either SKILL.md or reference files, not both, so the schema detail goes only in `references/schema.md`.